A bioinformatics analyst props his laptop open whenever Claude works through an hour-long cleanup of pipeline code, afraid that shutting the lid ends the job.

An SSH session in Claude Desktop runs Claude Code on a remote machine, such as his group's dev box, so the task can keep running there when he closes the laptop, goes offline, or quits Desktop. Three things stop it:

* He archives or deletes the session while Desktop is connected.
* The remote machine restarts.
* The remote machine ends his processes when the SSH connection closes.

With a Claude account, a task also waits or stops when the sign-in that Desktop gave the session expires. For a task of six hours or less, he sends his last message and waits two minutes after Claude starts to respond before closing the lid, so that Desktop can renew the sign-in.